Playback authorization, playback rights and delivery rules in a Brightcove account can be managed from Claude, and the same is true of Cloud Playout channels and SSAI ad configurations. Users who rely on Brightcove's Gallery, Interactivity, Audience or Social can work with those from Claude too. Each of these capabilities comes from the Brightcove MCP server, the connection behind the Brightcove plugin in the Claude marketplace.